**`rate_limits.spend_limit` in the Claude Code status line**

`rate_limits.spend_limit` is the object that a Claude Code status line script reads from its stdin JSON when running behind a Claude apps gateway with spend limits, once the first API response has arrived. Its fields include `used_percentage`, `used_usd` and `limit_usd`. The dollar fields can be absent, so this Python code produces `spend: $314.12 / $500` when `used_usd` exists and `spend: 63%` otherwise:

```python
rate = data.get('rate_limits', {})
spend = rate.get('spend_limit', {})
if spend.get('used_percentage') is not None:
    if spend.get('used_usd') is not None:
        parts.append(f"spend: ${spend['used_usd']} / ${spend['limit_usd']}")
    else:
        parts.append(f"spend: {spend['used_percentage']:.0f}%")
```